`anthropic.Anthropic()` creates the client that a Python app uses to call the Claude API, and it follows the line `import anthropic`. Both lines go at the top of the file. The app's system prompt can sit there too, defined once as a constant such as `SYSTEM_PROMPT`. This setup is for a clothing shop's returns assistant:

```python
import anthropic

client = anthropic.Anthropic()
SYSTEM_PROMPT = ("You answer questions about returns for a clothing shop. "
                 "Unworn items can be returned within 30 days of delivery.")
```